**Do I have to paste my API key into the Ruby client constructor?**

*I'm new to this and assumed the Claude client for Ruby needs the key as an argument, so mine is sitting in the script. Is that how it's normally done?*

No argument is needed. In the Anthropic Ruby SDK, a client built with no arguments finds its credentials in the environment:

```ruby
require "anthropic"

client = Anthropic::Client.new
```

It can use `ANTHROPIC_API_KEY`, `ANTHROPIC_AUTH_TOKEN`, or a profile created by signing in with the `ant` command-line tool (`ant auth login`). This is the preferred form for local development, so take the hardcoded key out of your script.

An explicit form exists, meant only for cases where you must inject one specific key:

```ruby
client = Anthropic::Client.new(api_key: "your-api-key")
```